**Limiting a listener to certain senders or subjects**

Restricting a listener script to mail from one address, or to subjects with certain words, is done in ordinary TypeScript in the email-agent demo from `anthropics/claude-agent-sdk-demos`. The examples test the incoming `Email` and exit before any action if the test fails; for subjects, they call `toLowerCase()` first and then `includes`. Such early returns do not belong to the exported `config`. They sit at the top of the exported `handler` function.

```typescript
if (!email.from.includes("boss@company.com")) return;
```